Features that a Claude Enterprise organization does not have enabled never show up among a custom role's permissions, because the Admin API leaves their rows out. This affects paging on `GET /v1/organizations/rbac_roles/{rbac_role_id}/permissions`: a page can be shorter than the requested `limit` even though more permissions follow. A loop that ends on a short page may miss grants. Role and permission list responses carry three top-level fields, `data`, `has_more` and `next_page`, and the loop should continue for as long as `has_more` is `true`.